A language-exchange app is porting its conversation-coach agent from a continuously polling Python process to a TypeScript handler that wakes on notifications. The agent depends on saved notes about each learner, and the team asks what the port must carry over to keep them reachable.

Those notes are in memory stores, which a Claude Managed Agents (beta) self-hosted worker can mount only with the work item's per-session secret. The old process polled with `run()` (`Run()` in Go), and a worker polling that way already holds the secret. A webhook handler claims each item itself, so it has to forward the secret explicitly.

In TypeScript, the secret goes in the `workSecret` argument of `handleItem()`. The Python equivalent is `work_secret` on `handle_item()`, filled from `work.secret`, and Go uses `WorkSecret` on `HandleItem()`.